`infrastructure/package-lock.json`, as checked in to the Long-Horizon Coding Agent demo (anthropics/riv2025-long-horizon-coding-agent-demo), had `resolved` URLs that pointed at an internal npm registry. As a result `npm install` failed with HTTP 401. Adding `--registry https://registry.npmjs.org` did not help, since the `resolved` fields in a lock file take precedence over that flag. The project's `LEARNINGS.md` gives the fix as deleting the lock file and regenerating it against the public registry:

```bash
rm infrastructure/package-lock.json
cd infrastructure && npm install
```